**Worked example: one Claude Tag Bundle for a whole Slack workspace**

An administrator has a Bundle in the beta Claude Tag organization API. A Bundle holds Plugins, repositories, credentials, and domains, and this one includes a Bundle Domain, an entry that allows or blocks requests to hosts. The administrator wants the Bundle available throughout a Slack workspace that is already set up, and wants the domain entry switched from allowing requests to blocking them.

First comes the attachment. Attach Bundle takes a Slack channel or a Slack workspace, and the administrator picks the workspace:

```
POST /v1/organizations/claude_tag/bundles/{bundle_id}/targets
```

That single attachment lets the Bundle be used in the workspace and in every channel in it.

Next, the administrator reads the entry with Get Bundle Domain:

```
GET /v1/organizations/claude_tag/bundles/{bundle_id}/domains/{domain_id}
```

The change goes to the same path with POST, which is Update Bundle Domain:

```
POST /v1/organizations/claude_tag/bundles/{bundle_id}/domains/{domain_id}
```

Most updates can omit whatever should stay the same, because an omitted field is unchanged, including a field inside `match`. This update changes `action`, though, so the request must carry `ports`, `methods`, and `path_patterns` too. The Bundle Domain keeps its identifier through the update, which means the same `domain_id` addresses it afterwards.

If the entry is no longer wanted later on, a DELETE request to that same path, named Delete Bundle Domain, removes it.